Project coordinator is an option that can appear while a user is creating a project in Claude. Turning it off creates a classic project. Two kinds of project exist: classic projects and the new version of projects, which is in beta. On Team and Enterprise plans where an owner has turned on the new version, users can create either kind.